A data scientist at Rahul's company got a temporarily higher spending cap when her request was approved automatically. Rahul, the Claude Enterprise admin, is about to write a new figure to that cap and wonders whether it will still drop back later.

That depends on the figure. The `anthropic_beta_spend_limit` resource in the Anthropic Terraform provider (public beta) shows such an automatic raise in its read-only `auto_raise` attribute. Setting the limit to a different amount before the revert, through the API or in claude.ai, ends the raise for good. `auto_raise` becomes `null` and the limit is not reverted, even if a later write sets the raised amount again.

Setting the same amount behaves differently: the raise stays in place, and the limit still reverts. Ending one raise doesn't rule out others, because a later period's automatic approval can start a new raise on the same limit.